**If agents for two different clients both run on Amazon Bedrock AgentCore, what keeps them apart, and how are permissions handled?**

Anthropic's financial services guide to building autonomous AI agents credits Amazon Bedrock AgentCore, the AWS set of services and tools for deploying agents in production, with two relevant features. The first is complete session isolation, which the guide says ensures that agents handling different clients' data never intersect. The second is integration with existing identity providers. According to the guide, that integration makes automated permission management possible, with permissions aligned to an institution's own access controls.